`ANTHROPIC_API_KEY`, once set in a job or shell, beats any profile that the Anthropic Terraform provider would otherwise use for the Claude API, and so does `ANTHROPIC_AUTH_TOKEN`. No warning is printed, so remove either variable. One exception exists: a provider block with a `profile` argument always uses the named profile and disregards all other credentials in the environment.

```hcl
provider "anthropic" {
  alias           = "admin"
  organization_id = var.organization_id
  profile         = "admin"
}
```